`budget_tokens` has no place in a Messages API request to Claude Fable 5.2. Pairing it with `thinking: {"type": "enabled"}` returns a 400 error, and so does `thinking: {"type": "disabled"}`. The reason is that adaptive thinking is always on for this model. A request is valid when it omits `thinking` or sends the adaptive type:

```json
{"thinking": {"type": "adaptive"}}
```

The effort parameter is the control for thinking depth on Claude Fable 5.2.